**Prompt caching**

Prompt caching is a feature for Claude, including when Claude is used through Amazon Bedrock, that makes responses arrive faster and lowers the cost of generating text. It achieves both by reusing computational work that Claude already performed for a previous request. The gain appears when a later request contains content that Claude has processed before, because that content does not have to be worked through a second time.